**Worked example: an organization-wide Claude apps gateway policy**

An operator wants every Claude Code developer to keep permission prompts, stay on a version that the company distributes, and run an audit script after file edits. One catch-all policy in `gateway.yaml` does this:

```yaml
managed:
  policies:
    - match: {}
      cli:
        permissions:
          deny:
            - "Read(./.env)"
          disableBypassPermissionsMode: disable
        allowManagedPermissionRulesOnly: true
        env:
          DISABLE_UPDATES: "1"
        hooks:
          PostToolUse:
            - matcher: "Edit|Write"
              hooks:
                - { type: command, command: /usr/local/bin/audit-edit.sh }
```

Everything under `cli` (or `code`, the recommended key, on gateway v2.1.296 or later) forms a complete `managed-settings.json` document in YAML. The CLI applies it at the managed tier, above user and project settings and instead of server-managed settings. Adding `policyHelper` or `wslInheritsWindowsSettings` would have no effect, since those are restricted to OS-level policy sources.

**Permissions.** The value `disable` blocks the prompt-skipping `bypassPermissions` mode and the `--dangerously-skip-permissions` flag. `allowManagedPermissionRulesOnly: true` limits which rules from user and project settings apply.

**Updates.** Variables in `env` merge into the CLI process. `DISABLE_UPDATES` blocks background and manual updates, which suits pinning versions through your own distribution. `DISABLE_AUTOUPDATER` stops background updates.

**The hook.** Its command executes on developer machines rather than on the gateway, so `/usr/local/bin/audit-edit.sh` must exist on every client OS that the policy covers.

**What developers see.** The settings arrive over the network, so the CLI shows a security approval dialog before it applies sensitive ones, and `hooks` is on that list. Had the operator added a proxy or base-URL variable, `apiKeyHelper`, `statusLine`, or `sandbox.bwrapPath`, those would need approval too.